**Q: Does Claude Sonnet 5.6 do computer use? Which tool version do I ask for?**

It does, through one route: the `computer_toolset_20260801` toolset. Send Claude Sonnet 5.6 any earlier version of the computer use tool and the request fails with a 400 error.

If your code currently targets Claude Sonnet 5.5 or Claude Haiku 5.5, look at what you run on Amazon Bedrock. Those two models accept `computer_20251124` there, so a Bedrock integration that works today with that version breaks once you point it at Claude Sonnet 5.6. Swap the tool for the toolset, drop the old tool's beta header, and update your request and agent loop.